**Q: File's uploaded and I have its ID. How does a new Claude Managed Agents session see it at a specific path? Using the PHP SDK.**

Mount it by listing it in `resources` when you create the session. `BetaManagedAgentsFileResourceParams::with()` takes the file ID and the `mountPath` where the file should appear. In PHP SDK 1.0.0+ (beta namespace):

```php
use Anthropic\Beta\Sessions\BetaManagedAgentsFileResourceParams;

$session = $client->beta->sessions->create(
    agent: $agent->id,
    environmentID: $environment->id,
    asyncTools: ['type' => 'enabled'],
    resources: [
        BetaManagedAgentsFileResourceParams::with(
            fileID: $file->id,
            mountPath: '/data.csv',
        ),
    ],
);
```

Here `$file` is the object returned by `$client->files->upload()`, and `$agent` and `$environment` were created beforehand. Agents are persistent, so store the agent ID and reuse it for each session instead of creating an agent in the request path.